Dmitri is assembling a reading pack for an evening class at a community center and wants to draw on a course about collaborating with AI. The center's coordinator asks him to write down who holds the copyright, which license applies, and who supported the work.

For "AI Fluency: Framework and foundations" on Claude Academy, the answers are stated in its acknowledgments. The course is copyright 2025 Rick Dakan, Joseph Feller, and Anthropic. It is released under the CC BY-NC-SA 4.0 license, so those are the terms for Dmitri and his coordinator to read. The course is based on The AI Fluency Framework by Dakan and Feller. Support came in part from the Higher Education Authority, Ireland, through the National Forum for the Enhancement of Teaching and Learning.